**A table that blocks the second attempt**

To avoid errors, a developer at an online language school stores every account that his tool has logged out of Claude and refuses to process the same one twice. Then a tutor's account is misused again in the afternoon, and the tool does nothing.

The table can be dropped. The Claude Enterprise Admin API's sign-out endpoint, `POST /v1/organizations/users/{user_id}/sign_out` (beta, `write:members` scope), is safe to repeat. If the person has picked up a new session, trusted device, or OAuth token since the earlier call, the later call ends it. If there is nothing left to end, the response is 200 anyway.

With the Python SDK, which sends the beta header itself, he runs the same call each time:

```python
client = anthropic.Anthropic()

user = client.beta.organization.users.sign_out("user_01AbCdEfGhIjKlMnOpQrSt")

print(f"id: {user.id}")
```